There is no need to resend both booleans when changing where a Claude Managed Agents `environment_variable` vault credential is injected. Take a credential with header and body substitution both on. An update that names only the body field turns that one off and keeps header substitution on:

```json
{ "injection_location": { "body": false } }
```

Running sessions apply the new value at their next operation. This field-by-field merge is how updates treat `injection_location`.